Priorities shifted at a camera rental shop, and the owner told the developer to halt the speed experiments on its Claude API gear recommendation chat right away. In a measured latency search, where many speed changes are weighed on an eval, a stop from the user means nothing more is billed, and the report gives what stands. The unfinished work still gets written down. However a search ends, its report lists the levers not tried, the configurations not run and the combinations not crossed, each with its expected size and the cost to test it, so the owner can see what resuming would buy. One outcome has its own wording: when the baseline, the setup already in use, turns out to be both of the search's results, the finding is "no changes recommended".